**Q: I run basically the same company review with Claude every quarter and rewrite the prompt from scratch each time. Any better habit?**

For recurring financial analyses with Claude, do two things: save the prompts that worked as templates, and establish a consistent prompt structure that you can reuse. A template is simply a successful prompt kept for next time, in which you change details such as the company or the period. This one could serve as a starting point:

```
Using Daloopa, retrieve Microsoft's (MSFT) revenue, operating margin, and free cash flow for Q1 2023 through Q4 2024, then calculate year-over-year growth rates
```

Its structure is data source (Daloopa, a financial data integration), ticker, metrics, time period and calculation.